**Q: How many tools does the Website Auditor plugin for Claude expose, and what are their exact names?**

Website Auditor, the Claude marketplace plugin for AI visibility checks and site audits, provides 14 tools:

- `get_sample_audit`
- `get_ai_visibility`
- `run_audit`
- `get_changes`
- `compare_competitors`
- `track_site`
- `untrack_site`
- `list_tracked_sites`
- `get_monitoring_status`
- `get_benchmark`
- `get_recommendations`
- `generate_schema`
- `get_report`
- `check_upgrade_status`

The plugin's listing explains two of them directly. With no API key, `get_sample_audit` returns a complete sample report in the exact shape that a real audit returns. With any valid key, `check_upgrade_status` reports your standing. Auditing your own site needs a Website Auditor subscription at $10/month.